**Where do status line script errors go?**

*My Claude Code status line script is failing somewhere, but the bar just sits blank. How do I see stderr or the exit code?*

Launch Claude Code in debug mode:

```bash
claude --debug
```

The debug log records two things at different frequencies. Your script's stderr is logged on every status line invocation. Its exit code is logged only on the first invocation in a session, so look near the start of the session for that value. The exit code matters because Claude Code shows the script's output only after it exits with code 0.

A second route is to ask Claude to read your settings file and execute the `statusLine` command directly, which surfaces the errors that the blank bar hides.